Henrik left a refactoring session on a remote server set to accept edits without asking, then closed his laptop's app for the night. While it was closed, the session moved into planning. When he launched the app the next morning, he expected his saved choice to return, but the session was still planning.

Claude Desktop v6.28899.2 (2026-11-19) made that the intended result. SSH sessions in Code that were saved in Auto, Accept edits or Bypass permissions stay in Plan or Manual at launch if they moved there while the app was closed. Henrik's session was saved in Accept edits and had moved to Plan, so launching the app left it in Plan. After reopening an SSH session, he should check which mode it is in before counting on the saved one.